**Tracking cost and detecting the end of an event stream**

Running totals for a beta Managed Agents session on Amazon Bedrock arrive at intervals as snapshots of cumulative usage and tracked list cost; each one is a `session.usage` event. A consumer also has to recognize when a session has been removed. Deletion closes any event stream that is open for that session, and no later events will come, so the consumer can stop listening once it sees the event typed `session.deleted`.